**Our chemists already run property predictions elsewhere. Am I right that the point of the Inductive Bio plugin for Claude is to get those predictions without switching tools?**

That matches how Inductive Bio's Claude marketplace listing frames it. The listing says that when ADMET predictions (absorption, distribution, metabolism, excretion, and toxicity) appear directly in conversation, scientists can do three things without leaving their existing workflow: evaluate compounds, triage ideas, and prioritize which molecules to synthesize. A chemist discussing several candidate structures with Claude, for example, could see predictions in that same conversation while deciding which to make first. This benefit is the listing's claim about the plugin.